**Q: Can I chat freely on a Claude message thread and only decide on a JSON schema when I reach the final turn?**

Not on that same thread. With message threads, a Claude API beta, you give the structured output format when you create the SDK helper, and later turns can't change it. Once the format is in place, Python and TypeScript return the parsed result from `thread.parse(...)`. Ruby works in two steps: include `output_config: {format: MyModel}` in the call to `thread(...)` that creates the helper, then read `reply.parsed_output` on the reply. Here `MyModel` stands for your own model class, which describes the output you want.